**Q: I already capture camera video with an `IZoomSDKRenderer` in the Zoom Meeting SDK for Windows. I figured the same `RAW_DATA_TYPE_VIDEO` subscription would hand me a participant's shared screen too. Will it?**

Screen share uses a different data type. The renderer receives a participant's share frames through `subscribe(userId, RAW_DATA_TYPE_SHARE)`, with the same renderer and delegate pattern as video capture. In the example from the partner-built Zoom plugin (Anthropic's knowledge-work-plugins repository), a successful subscription is followed by an optional step: the delegate's `enableFileOutput("share_capture.yuv")` saves the frames to a file. In this shortened excerpt, `g_shareRenderer` is the renderer and `g_shareDelegate` is the example's `ZoomSDKShareRendererDelegate`:

```cpp
err = g_shareRenderer->subscribe(userId, RAW_DATA_TYPE_SHARE);
if (err == SDKERR_SUCCESS) {
    // Optionally save to file
    g_shareDelegate->enableFileOutput("share_capture.yuv");
}
```